EFS platform troubleshooting addresses three kinds of issue for an organization that serves its customers with Anthropic's Enterprise Frontier Safeguards (EFS): refused changes, missing controls, and error codes. It stands apart from routine customer management, which covers tracking approval status, reviewing Safety Cases, tracing Access Transparency records, and telling a customer when their key or bucket fails.